**My user sent a follow-up while Claude was working, then hit Stop. I figured `interrupt()` flushes everything queued, so I resend the follow-up. Right approach?**

Skip the resend. In an Agent SDK streaming-input session, `interrupt()` ends the response in progress, and it doesn't discard messages that you sent earlier and Claude hadn't read yet. Those messages still reach Claude once the interrupted response ends.

In your case the interrupted response finishes with an `error_during_execution` result, the session remains open, and an unread follow-up is then delivered. This applies whether you call `interrupt()` on the `Query` object in TypeScript or on the `ClaudeSDKClient` in Python, so a Stop button built on it doesn't clear pending input.